In the Python SDK for the Claude API, `client.messages.create` stops parallel tool calls when given one extra argument, `tool_choice`. The `model`, `max_tokens`, `tools` and `messages` arguments stay as in a standard tool use request. With the value below, `claude-opus-5-6` calls at most one tool per response, although the question names two cities.

```python
client = Anthropic()

response = client.messages.create(
    model="claude-opus-5-6",
    max_tokens=1024,
    tools=[
        {
            "name": "get_weather",
            "description": "Get the current weather in a given location",
            "input_schema": {
                "type": "object",
                "properties": {"location": {"type": "string"}},
                "required": ["location"],
            },
        }
    ],
    tool_choice={"type": "auto", "disable_parallel_tool_use": True},
    messages=[
        {"role": "user", "content": "What is the weather in San Francisco and New York?"}
    ],
)
```